Skills in Claude Managed Agents, the beta feature that gives agents reusable, filesystem-based expertise, are not eligible for zero data retention (ZDR). One exception exists: self-hosted Managed Agents under Legacy ZDR. Sessions in Managed Agents are stateful resources, and the transcript of a session persists until you delete it.